The `search` skill in Anthropic's enterprise-search plugin includes deduplication rules for results gathered from several connected tools. Claude is to identify the same information appearing in more than one place, for example a decision discussed in chat and also confirmed via email. Related results are grouped together so that duplicates are not shown, and the most authoritative or complete version is preferred.